**Low key overlap signals two different systems**

Two inputs can describe the same kind of record, one arriving by connector and one by export file, while sharing few keys or none. That result shows they come from different systems, so merging them is ruled out, as is listing all records of one as unmatched against the other. Only the authoritative input is joined, identified by asking the user or from the *Source of truth* line in the plant profile, and the remaining one is named and put aside. Claude for Manufacturing runs this overlap check in data-consolidate, ahead of the join.